**pytest settings in anthropic-sdk-python: `filterwarnings = error` and `-n0`**

`filterwarnings = error` is the pytest setting that makes warnings into errors in the Anthropic Python SDK's repository, so introducing a new warning fails the suite. The suite also runs under xdist, which is why refreshing snapshots needs the `-n0` flag:

```sh
./scripts/test --inline-snapshot=fix -n0
```

Adding `--http-record` to that command refreshes the HTTP snapshots.